The CoCounsel Legal connector for Claude launches with one capability, Westlaw Deep Research, which runs research on U.S. federal and state law and returns fully cited reports. According to its README in the claude-for-legal repository, the connector "will expand to additional CoCounsel Legal capabilities over time." The README does not name those capabilities or give dates for them.